Claude Tag in Slack has a two-step recovery for denials from Inference hooks, the Claude Enterprise feature that lets an organization's AI security server block requests. Step one is editing the denied message, or deleting it if it is a reply. Step two is sending this on its own where Claude was answering, either in that thread or at the channel's top level:

```
@Claude !restart
```

The order is fixed because the new session rereads the messages still in Slack.